Only the host may end an embedded Zoom meeting, and the Zoom Meeting SDK call for that is `client.endMeeting()`. A participant who simply wants to exit calls `client.leaveMeeting()` instead. Where the user lands after leaving Client View, the SDK's full-page mode, is decided at initialization: the Zoom plugin's Embed Meetings guide says they are redirected to the `leaveUrl` given to `init()`.

```javascript
ZoomMtg.init({
  leaveUrl: 'https://your-app.com/meeting-ended',
  success: () => {
    // call ZoomMtg.join() here
  }
});
```